# Annotated timeline: the Anthropic Python SDK in July 2026

July 2026 brought the Anthropic Python SDK changes to memory, stop reasons, tools and fallbacks. Each entry below also points to the related release before or after it.

**2026-07-02, version 0.116.0.** The SDK added the beta header `agent-memory-2026-07-22`. *Background:* Memory for Claude Managed Agents had entered public beta in version 0.97.0 on 2026-04-23.

**2026-07-16, version 0.117.0.** Two features gained support: dreaming and MCP Tunnels. *Follow-up:* on 2026-08-13, version 0.122.0 added `output_behavior` to dream creation. With it, the caller picks whether the dream creates a new memory store or updates the input store in place.

**2026-07-23, version 0.119.0.** A new stop reason, `model_context_window_exceeded`, joined the values that report why a response ended.

**2026-07-24, version 0.120.0, tools.** The release added tool addition and tool removal blocks, as well as `tool_change` events. *Follow-up:* the `mid-conversation-tool-changes-2026-07-01` beta was added in version 0.121.0 on 2026-08-07, so its SDK release date falls more than a month after the date in its name.

**2026-07-24, version 0.120.0, fallbacks.** Fallbacks handle requests that end in a refusal, on either the server or the client. This release widened the set of client-side fallback credit token types and introduced a default option for server-side fallbacks. *Background:* requests sent by the refusal-fallback middleware had carried the tag `fallback-refusal-middleware` since version 0.111.0 on 2026-06-18.

A project pinned at 0.120.0 has every July entry above but lacks both August follow-ups.